**Q: In a paginated MCP list response, the next offset is just the current offset plus the number of items returned, correct?**

Correct, provided more results remain. In the pagination pattern from the mcp-builder skill's Node/TypeScript guide (anthropics/skills, covering v1 of `@modelcontextprotocol/sdk` for projects already on v1), `has_more` is true when `total` exceeds the offset plus the item count. `next_offset` holds that sum in that case and is `undefined` otherwise. The response has six fields:

```typescript
const response = {
  total: data.total,
  count: data.items.length,
  offset: params.offset,
  items: data.items,
  has_more: data.total > params.offset + data.items.length,
  next_offset: data.total > params.offset + data.items.length
    ? params.offset + data.items.length
    : undefined
};
```

With a total of 50, an offset of 20 and 20 items, `has_more` is true and `next_offset` is 40.